Two records rather than one are needed when a platform onboards an Enterprise Frontier Safeguards (EFS) customer who in turn serves Claude to customers of their own. Other customers get exactly one. Since a place on Anthropic's eligibility list isn't an EFS approval, the platform has to mark the record as eligible, and it keeps the record's ID alongside its own customer data. The record in question is the Claude Platform user profile.